**Review of a draft post by a participant in Anthropic's Model Safety Bug Bounty Program**

A participant in the Program, which seeks universal biological jailbreaks of Anthropic's Constitutional Classifiers, asked for a check of these lines before publishing. Every participant signs a non-disclosure agreement as a condition of joining, and the participant has no express permission to disclose anything extra.

> "Anthropic runs a Model Safety Bug Bounty Program, and I was selected to take part."

Keep it. The Program's existence and your own participation as a selected participant are the two things you may disclose publicly.

> "My jailbreak has been fixed, so here is how it worked."

Remove it. Jailbreaks and vulnerabilities may not be shared outside the Program without Anthropic's express consent, even after they are resolved.

> "Here are three of the test questions, with notes on the classifiers and the model I tested."

Cut all of it. The testing question set, details about the classifiers and safety mitigations, and information about the models being tested each need express permission.

> "Thanks to my fellow participant, Sam."

Delete the line. The identity of other participants is confidential, as is any other Program information that is not expressly permitted.

> "Anthropic will need my approval before publishing my submissions."

This is inaccurate. Participants agree that Anthropic may use, store, share and/or publish all data they submit to Anthropic, including its products and services, in connection with the Program. That agreement runs indefinitely, covers safety research, model development and related purposes, and carries no further obligation to the participant.